**How to inspect a smart contract with Claude and the Etherscan connector**

Inspecting and auditing contracts is one of the uses suggested by the Claude marketplace listing for the Etherscan connector. A smart contract is a program deployed at a blockchain address. Starting from that address, an inspection can proceed in these steps.

1. **Confirm the network.** The tool `get_supported_chains` lists every chain that the connector supports.
2. **Read the code.** Claude can read verified source code with `get_contract_source`.
3. **Read the interface.** The tool `get_contract_abi` returns the ABI (application binary interface), the description of how the contract is called.
4. **Trace the origin.** With `get_contract_creation`, Claude can find the contract's creator and its creation transaction.
5. **Turn dates into blocks.** Event logs are queried over a block range, so a period of time can first be converted with `get_block_by_timestamp`, which resolves a block from a timestamp.
6. **Pull the events.** The tool `get_logs` queries event logs by address and topics across that range.
7. **Verify.** According to the listing, addresses, hashes, amounts and timestamps are kept exact in results, which lets a user check them on Etherscan.

The same listing suggests other uses: investigating wallets and transactions, tracing token flows, monitoring gas, and answering onchain questions in plain language. For gas, the fee paid for running transactions, `get_gas_oracle` reads live gas-oracle prices.